Pasting addresses straight from the browser, a developer of a cycling-repair helper lists `https://example.com/blog` as a preferred site and adds a second list of sites to avoid. The Messages API answers with a 400 error.

Claude's web search tool takes either `allowed_domains` or `blocked_domains`. A request carrying both is rejected with a 400, so the developer must choose one. `allowed_domains` includes results only from the listed domains, while `blocked_domains` keeps the listed domains out of the results.

The entry format also needs fixing. Each entry is a bare domain with no scheme such as `https://`, and a path may follow it. Both `example.com` and `example.com/blog` have the right form. Since the helper should rely on a few known repair guides, the allow list fits:

```json
{
  "type": "web_search_20250305",
  "name": "web_search",
  "allowed_domains": ["example.com/blog", "trusteddomain.org"]
}
```